**When a path needs no `@` in the `ant` CLI**

Uploading a file to the Claude API with Anthropic's `ant` CLI takes an ordinary path such as `./scan.pdf`. Developers used to writing `"@./scan.pdf"` in request bodies can drop the at-sign here: that marker tells `ant` to replace a string with file contents, whereas a flag built for paths already knows that its argument is one. Flags of this native file-path kind accept the path as is, and `--file` on `ant files upload` is an example.